**Q: "Pipeline coverage" in the business pulse: how is it calculated, and what's a good number?**

The business-pulse skill in Anthropic's Small Business plugin defines pipeline coverage as weighted pipeline divided by the monthly revenue target. By default, 2x the monthly target or more is green, 1–2x is yellow, and below 1x is red. With a target of 50,000 and a weighted pipeline of 75,000, coverage is 1.5x, which is yellow. The result depends on the target being right, and the skill's thresholds file marks it `# TODO: confirm target with owner`, so the owner should confirm that figure.